# Lab exercise: from a PDF on disk to a Claude summary (Ruby)

**Goal.** Use the Claude Files API to send a PDF once and then ask `claude-opus-5-6` about it in a Messages API request.

**Setup.** Install version 1.64.0 or later of the Anthropic Ruby SDK. The Files API is out of beta, and from that version `client.files` needs no beta header. Put a file named `report.pdf` in the working directory. In the code below, `client` is an SDK client that you have already created.

**Task 1: upload.** Load Ruby's `pathname` library first, then send the file.

```ruby
require "pathname"

file = client.files.upload(
  file: Anthropic::FilePart.new(Pathname("report.pdf"), content_type: "application/pdf")
)
```

**Task 2: reference.** The object stored in `file` has an `id`. Pass that value as `file_id` inside a content block, followed by a text block holding the instruction.

```ruby
message = client.messages.create(
  model: :"claude-opus-5-6",
  max_tokens: 16000,
  messages: [{
    role: "user",
    content: [
      { type: "document", source: { type: "file", file_id: file.id } },
      { type: "text", text: "Summarize this document." }
    ]
  }]
)
```

**Check your understanding.**

1. *Which call carries the PDF itself?* `client.files.upload` does. The message names the file by its ID.
2. *What connects the two tasks?* The `id` returned by the upload becomes the `file_id` of the request, which is why the upload has to come first.
3. *Which headers did you add for the Files API?* You added none, because SDK 1.64.0 or later uses `client.files` without a beta header.
4. *Where does the PDF's media type appear?* It is the `content_type:` argument, set to `"application/pdf"`.